# Questions about credentials that mcpdo stores

*`mcpdo` is the experimental connection client shipped in `@modelcontextprotocol/inspector`.*

**Where do tokens go on a machine with no OS keychain?**
Into the shared `secrets.json` file. Memory is never used, because each `mcpdo` command and the daemon that holds connections run as separate processes. Unless a key is supplied, that file is plaintext.

**How can I see what is stored?**
Run `mcpdo auth/list`. Each credential carries the catalog or connection names it is "known as", and `● live` appears beside any credential that an open connection currently holds.

**Can I check a token's scopes without exposing it?**
Yes. `mcpdo auth/show <url-or-name>` prints a summary, not the token. For a JWT the summary holds the decoded claims: issuer, audience, subject, client, scopes, issued-at and expiry relative to now. An opaque token yields the `scope` and `expires_in` values from the token response.

**Does `auth/show` confirm that a JWT is authentic?**
No. It decodes the claims and does not verify the signature.

**How do I remove credentials?**

```bash
mcpdo auth/clear my-server      # one, by friendly name or store URL
mcpdo auth/clear --all --yes    # every stored credential
```

**Which commands cover enterprise sign-in?**
Enterprise-managed authorization (EMA) has its own trio: `auth/ema-login`, `auth/ema-status` and `auth/ema-logout`. One sign-in to the identity provider lets later connections to EMA servers proceed silently. To treat a catalog entry as enterprise-managed for a single connect, add `--ema` to `mcpdo connect <name>`, which overrides the entry's `oauth.enterpriseManaged`. That requires the entry's OAuth client ID and secret, so ad-hoc targets are excluded.